A computer science student works through a spec and design mockups for an app that splits bills among friends. When she opens the final folder of the workshop, she finds a to-do list app and assumes she has the wrong project.

She is in the right place. Phase 3 of Anthropic's How We Claude Code workshop, in `phase-3-verify/` of the anthropics/cwc-workshops repository, is a separate Vite + React todo app. It is not the bill-splitting app of phases 1 and 2. Its purpose is to demonstrate a verifiable component architecture, in which every unit declares fixtures, invariants, and a machine-readable DOM contract that an agent or CI can observe at runtime. Unlike the first two phases, which ship as prompts only, phase 3 is fully built. Its design write-up is `phase-3-verify/README.md`.